**Two spellings across v2 releases of the Claude Go SDK**

Within v2 of the Claude Go SDK, six beta union fields are spelled differently depending on the release, so an `undefined` or `unknown field` error on one of them calls for trying the other form. The latest version uses `OfBetaManagedAgentsAgent`, `OfBetaManagedAgentsAdvisor`, `OfBetaManagedAgentsMultiagentSelf`, `OfBetaManagedAgentsAgentWithOverrides`, `OfBetaManagedAgentsModelConfigEffortBetaManagedAgentsEffortLevel`, and `OfContainer`. Older v2 versions use, in the same order, `OfBetaManagedAgentsAgents`, `OfBetaManagedAgentsAdvisors`, `OfBetaManagedAgentsMultiagentSelfs`, `OfBetaManagedAgentsAgentWithOverridess`, `OfBetaManagedAgentsModelConfigsEffortBetaManagedAgentsEffortLevel`, and `OfContainers`. Only the agent and advisor fields have matching constructors in v2, and those follow the same respelling. `MessageCreateParamsContainerUnion` is an exception and retains `OfContainers`.